Sensitivity label blocking is a Claude Enterprise plan feature of the Microsoft 365 connector. Owners and Primary Owners connect a Microsoft Entra tenant and choose which Microsoft Purview sensitivity labels to block. The connector then checks SharePoint and OneDrive files, email, and email attachments before giving Claude the content. The block covers everyone who connects with a work or school account from that tenant. It does not cover people connecting from another tenant or with a personal account.